**Customer.io plugin: Journeys and Design Studio**

The Customer.io plugin connects Claude to Customer.io, and its Claude marketplace listing names two parts of Customer.io that it works with. In Journeys, the listing says, users can build and analyze automations, segments and profiles. In Design Studio, they can draft emails. Both kinds of work go through the official MCP connector.